An error report from the Claude Science desktop app went to the error-reporting service Anthropic uses whenever the app ran into an error. It identified the error type and where the error occurred in Claude Science's own code. Each report also included the app version, its runtime version, the operating system version, and the app's most recent telemetry events. The desktop app has since closed.